Showing clearly how forecasts moved after a quarter takes four columns: `Old Est`, `New Est`, `Change` (as a percent) and `Reason` (kept brief). Each fiscal year gets three rows, one apiece for revenue, EBITDA and EPS, such as `FY2025E Revenue`. The revisions cover the quarters left in the current year and the following year, with the year after that as a possible addition. This `UPDATED ESTIMATES` template comes from Step 9, Update Financial Model, of the earnings-analysis skill in Anthropic's earnings-reviewer plugin.